# Worked example: a weekday pipeline digest as a Claude scheduled task

A sales operations lead wants a summary of deal movement waiting in the team channel each morning without anyone asking for it.

**Choosing the feature.** A Claude skill, which is a set of instructions for a task, runs when someone triggers it. A scheduled task is a saved prompt that Claude runs automatically on a schedule. The digest has to arrive unprompted, so it calls for a scheduled task.

**Creating it.** The lead could enter a prompt and pick a schedule under Scheduled in the sidebar. Asking Claude in natural language also works, and most scheduled tasks get created this way. The lead sends:

```
Set up a scheduled task for every weekday at 8am: pull our open pipeline from the connected CRM, summarize the deals that changed stage yesterday, and post the digest to our team channel.
```

**Checking the first run.** A scheduled task has the same access as any other Claude task, so this digest is posted to the real channel. After the first run, the lead opens it and asks three questions:

- Is the digest there?
- Does it cover yesterday's stage changes?
- Does it read the way the team expects?

Punctuality alone doesn't pass the check, because a team quietly stops trusting a task that posts the wrong summary on time.

**Spreading the habit.** Having run one personally, the lead asks champions (the department power users who help teammates adopt Claude) to teach it. The goal in the Habit phase, the last stage of enablement, is one scheduled task per user, such as a daily digest or a weekly report. The lead also makes a Claude-generated digest the standard for the weekly pipeline review.